**The memory version `redact` route**

The `redact` route redacts one memory version in a memory store on Claude Models on Google Cloud (Anthropic managed):

```
POST /v1/memory_stores/{memory_store_id}/memory_versions/{memory_version_id}/redact
```

Google Cloud IAM checks the caller for `memoryStores.update` and returns an HTTP 403 error when that permission is missing. Two predefined roles include it, `roles/claude.admin` and `roles/claude.user`. The third, `roles/claude.viewer`, lacks it and so cannot redact a version.